Every single call fails in a Go service that turns weather data into briefings for sailors, although the client was created without any visible problem. The code supplies a key and also names saved "work" credentials as a fallback, which earned only a logged warning before the upgrade.

In the Go SDK v2 (API version `2026-10-21`), a client holds one credential. It comes from `option.WithAPIKey`, `option.WithAuthToken`, `option.WithConfig`, `option.WithProfile` or `option.WithFederationTokenProvider`. Passing two of them to `anthropic.NewClient` is an error. Since `NewClient` has no error return value, the problem surfaces later: each request from that client fails with it.

```go
// Every request fails in v2
broken := anthropic.NewClient(
	option.WithAPIKey(apiKey),
	option.WithProfile("work"),
)

// Pass only the one you want
client := anthropic.NewClient(option.WithAPIKey(apiKey))
```